Before a marketing team adds a new plugin to Claude, its web developer wants to see which operations the plugin exposes for getting a page online and measuring its readers. The plugin is Docfarm, from the Claude marketplace, and its listing names its tools, the individual operations it provides. Eight of them concern hosting, uploading, sharing and tracking. For hosting and uploading, the developer finds `host_html_content`, `get_upload_url` and `finalize_upload`. The names `get_doc_url`, `get_share_link` and `get_doc_status` refer to a document's address, share link and status. Two carry tracking in their names: `get_tracking_snippet` and `track_html_page`. These tools line up with Docfarm's stated purpose of converting content built with Claude into a secure, trackable link.